"Three of you, proofread this," the lead agent wrote in its shared instruction, and only one helper appeared. Hana, who maintains a localization pipeline in Python, wants to know what decides the headcount.

In the async subagents pattern of the Claude Cookbook recipe "Async multi-agent orchestration" (Anthropic Python SDK, asyncio), the lead starts helpers with a custom tool named `create_subagents`. Its handler spawns one helper per entry in `per_subagent_instructions`. When that list is omitted or empty, it falls back to `[""]` and exactly one helper starts:

```python
base = block.input["base_instruction"]
per = block.input.get("per_subagent_instructions") or [""]
for suffix in per:
    first_user_turn = f"{base}\n\n{suffix}".strip()
```

Here `block` is the lead's tool-use block. Each helper's first user turn is the base instruction, a blank line, and its own suffix; with an empty suffix, `.strip()` leaves only the base. To get three proofreaders, Hana's lead must send three entries, such as one each for French, German and Korean.